**Silencing developer hooks while keeping an application's own callbacks**

An Agent SDK application may want its SDK hook callbacks to run while every hook from user, project or local settings, agent frontmatter and the SDK `settings` option stays off. It cannot turn off hooks that an administrator set in managed settings; those continue regardless. With TypeScript Agent SDK v0.3.309 or later, or Claude Code v2.1.309 or later, the application gets this result by passing the value below as `managedSettings`. Where an administrator manages the machine and has not allowed hosts to add policy, Claude Code can ignore the value.

```json
{ "disableAllHooks": true }
```